How did Claude arrive at $81.00 for a $120 jacket with 25% off, a $15 coupon and 8% sales tax? A shopper could learn that from a short account of the reasoning, such as a comparison of applying the discount first or the coupon first, shown on screen as it comes in and followed by the answer. Showing people the route to an answer in this way is the purpose of streaming thinking summaries on the Claude API.